**Allowing skills from plugin servers and other non-connector MCP servers**

A Team or Enterprise administrator may want members who use `/login` in Claude Code to load skills from plugin servers or other Model Context Protocol (MCP) servers that aren't connectors. That calls for trust in those servers, as prompt injection or a skill's own instructions and code can cause unintended actions by Claude. The change goes into managed settings, in whichever admin source in use ranks highest. Cloud sessions need it in server-managed settings, whose effect on device settings should be checked first. The key is `disableDirectMcpSkills`, and the value is `false`.